A developer sets up Microsoft Foundry for the Anthropic CLI (`ant`) and finds that it is not being selected. Two things are worth checking. The installed version must be 2.6.0 or later. And the input must be one that triggers Foundry: the `--foundry-resource` flag, `ANTHROPIC_FOUNDRY_AUTH_TOKEN` or `ANTHROPIC_FOUNDRY_API_KEY`. The variable whose name resembles the flag, `ANTHROPIC_FOUNDRY_RESOURCE`, is not enough when it is the only one set.